Two grant types and three client authentication methods are supported for token requests in signing in with Claude (beta). For the grant type, an app chooses between `authorization_code` and `refresh_token`. For client authentication, the listed methods are `none`, `client_secret_post`, and `private_key_jwt`. All of these requests go to `https://auth.claude.com/v1/oauth/token`, the URL that the discovery document publishes as `token_endpoint`.